Kwame is writing a flight booking tool in TypeScript and wants it to reject both badly formatted dates and dates already gone, with a message that says what today is.

Model Context Protocol (MCP) proposal SEP-1303 (created 2025-08-05, Final, preserved as a historical record) illustrates its case with a `zod` validation schema for such a tool:

```typescript
departureDate: z.string()
  .regex(/^\d{2}\/\d{2}\/\d{4}$/, "date must be in dd/mm/yyyy format")
  .superRefine((dateStr, ctx) => {
    const date = parseDateFr(dateStr);
    if (date.getTime() < Date.now()) {
      ctx.addIssue({
        code: z.ZodIssueCode.custom,
        message:
          "Dates must be in the future. Current date is " +
          formatDateFr(new Date()),
      });
    }
    return true;
  })
  .describe("Departure date in dd/mm/yyyy format");
```

The regex checks the format, and `superRefine` adds a custom issue for past dates. Only the regex can be described in the tool's input JSON schema. Kwame's MCP server should return the message as a Tool Execution Error, a tool result with `isError: true`, so the model can read it.